The legal-response skill, run with the command `/legal-response`, belongs to the Legal Productivity Plugin in Anthropic's knowledge-work-plugins GitHub repository. It drafts replies to common legal inquiries from configured templates. One of its response categories is privacy inquiries, which it divides into five sub-categories: cookie/tracking inquiry responses, privacy policy questions, data sharing practice inquiries, children's data inquiries and cross-border transfer questions. The inquiry type for this category is `privacy` or `privacy-inquiry`.